**The tool call block has closed, so the action is approved, right?**

Our streaming Claude agent deletes old files. We start the deletion once we see `content_block_stop` for the tool call, on the theory that anything Claude finished sending has passed its checks.

**Answer:** A finished tool call is not an approval. Safety classifiers keep checking a Claude API response while it streams, and a refusal can still arrive after the tool call has been sent in full. You only learn the outcome from the stop reason, which the Messages API puts in the `message_delta` event near the end of the stream. For any tool that changes something, like your deletion, hold the call until that stop reason arrives and check whether it is `"refusal"` before running anything.